Messages a developer exchanges with Claude Code in the command-line interface can be encrypted with the organization's own key on Claude Enterprise. So can data from Claude in Chrome, from Office agents (Claude for Outlook is one), from Cowork running in Claude Desktop, and from the beta Claude Science. An organization gets this coverage by setting up a customer-managed encryption key, known as CMEK.